`memory_store` entries in a Claude Managed Agents session's `resources[]` array are limited to 8. Each entry attaches one memory store, a workspace-scoped collection of small text documents that persists across sessions (public beta), and each store appears at its own `/mnt/memory/<store-name>/` directory. Because stores attach only when the session is created, the full set of up to 8 has to be chosen in the create call.